**Three Ways an MCP Evaluation Question Fails**

An MCP server supplies tools that a language model can call, and an evaluation tests whether a model can answer realistic, difficult questions using only those tools. The MCP Server Evaluation Guide, stored at `skills/mcp-builder/reference/evaluation.md` in Anthropic's anthropics/skills GitHub repository, keeps evaluations in XML. An `<evaluation>` root element holds `<qa_pair>` elements, and each pair contains one `<question>` and one `<answer>`. A pair can fit this format and still be a poor test, and the guide names three ways.

The first is an answer that moves:

```xml
<qa_pair>
   <question>How many open issues are currently assigned to the engineering team?</question>
   <answer>47</answer>
</qa_pair>
```

Issues are created, closed and reassigned, so the number changes. The question depends on dynamic "current state" instead of stable data.

The second is a question that is too easy:

```xml
<qa_pair>
   <question>Find the pull request with title "Add authentication feature" and tell me who created it.</question>
   <answer>developer123</answer>
</qa_pair>
```

Because the exact title is given, a straightforward keyword search solves it. The model needs no deep exploration or understanding, and it performs no synthesis or analysis.

The third is an answer with an ambiguous format:

```xml
<qa_pair>
   <question>List all the repositories that have Python as their primary language.</question>
   <answer>repo1, repo2, repo3, data-pipeline, ml-tools</answer>
</qa_pair>
```

A list can come back in any order, and a model might write it as a JSON array, with commas or with newlines. Direct string comparison, which checks the model's reply against the stored text, has difficulty verifying such an answer. The guide says it is better to ask for a specific aggregate, such as a count, or a superlative, such as most stars.